Mireille administers a genomics lab's Linux compute nodes, where home directories are mounted `noexec`. She has installed Claude Desktop's remote server and Claude Code under `/usr/libexec/claude-desktop-ssh`, and she wants researchers' laptops to use those copies for SSH remote sessions. She added the setting to her own laptop's local configuration, and nothing changed.

The key she needs is `sshHostProgramsPreinstalled`, and Claude Desktop takes it only from device management. Three other places have no effect: Claude Desktop ignores the key in the local configuration, in a bootstrap server's response, and in the Enterprise Admin Console. Mireille should set it to `true` in the machine-level profile or policy, together with the lab's other Claude Desktop keys, and deliver it to one pilot device first. The remaining laptops follow after the pilot. Turning the key on interrupts running work, so she tells users beforehand.